**Comparison sheet: `/usage` next to `/cost` in Claude analytics**

Claude Platform's Usage and Cost Analytics API (beta, header `anthropic-beta: analytics-usage-cost-2026-08-24`) reports the same traffic in two units.

| | `GET /v1/organizations/analytics/usage` | `GET /v1/organizations/analytics/cost` |
|---|---|---|
| Measures | Token counts by type, request counts | Cost in USD |
| Default `order_by` | `total_tokens` | `amount` |
| Other `order_by` values | `output_tokens`, `uncached_input_tokens`, `requests`, `time` | `list_amount`, `time` |
| Dimensions of its own | None | `cost_type`, `token_type` |
| Priority Tier traffic | Shown with `service_tier: "priority"` | Zero token cost |

**What carries over.** A filter, dimension, or time bucket that the usage endpoint accepts is accepted by the cost endpoint too. `group_by[]` allows five dimensions, and the two cost-only dimensions can be added beyond those five.

**What doesn't.** The ranking metrics differ. Only `time` appears in both lists, so ranking by `requests` is a job for the usage endpoint.

**Two prices per row.** `list_amount` is what the traffic costs at list prices. `amount` is the figure after discounts, with credits not yet taken off.

**Where the two views diverge.** Requests served under a Priority Tier commitment have tokens on the usage endpoint but add nothing in token cost to `amount` or `list_amount`, since the commitment covers them. The fee for the commitment is billed separately and appears nowhere in this data. Two kinds of charge still apply: web search on those requests is billed at the standard rate, and traffic above the committed capacity is served and priced as standard tier.